Searching for a Terraform plugin to manage Claude resources, an intern at a beekeeping-supplies shop finds several similar names and wonders whether the choice matters.

It does. The Anthropic Terraform provider, which is in beta, has exactly one official source address, `anthropics/anthropic`. A provider executes with access to the Anthropic credentials of whoever runs it. A copy fetched from some other address would get that access too and could read those credentials.

The intern should write the address into `required_providers` character for character:

```hcl
terraform {
  required_providers {
    anthropic = {
      source = "anthropics/anthropic"
    }
  }
}
```

With that block in place, `terraform init` installs the provider from the Terraform Registry. Any other value for `source` points at something that isn't the official provider.